Kustomize overlays and `kubectl apply` are how a recycling contractor ships everything, including the connection that its route-planning assistant depends on. When the credential comes due for replacement, the developer finds procedures for Helm and Docker Compose and none labeled for their tooling.

Claude Enterprise MCP tunnel installs that are deployed with Argo CD or `kubectl apply`, Kustomize included, replace a connect token by following the Helm instructions wherever the tool has none of its own.

The contractor therefore picks between the two Helm paths. A team that creates the token's Secret itself stores the new token in a new Secret and switches to it. A team whose secrets tool writes the token keeps the existing Secret and restarts the pods. In both cases, wait until no old pod remains and each new pod is Ready (connected to Anthropic), and keep the old token active throughout the switch.